**Go/no-go criteria for sending real traffic to an Enterprise Frontier Safeguards workspace**

Use these gates before cutting traffic over to a Claude Platform on AWS workspace that has Enterprise Frontier Safeguards (EFS, beta) turned on. A single no-go holds the cutover.

**Gate 1: the workspace is the right one.**
An organization with a Legacy Zero Data Retention (ZDR) arrangement must use a newly created workspace whose **Enterprise Frontier Safeguards** card was selected at creation. *No-go* if real traffic has been scheduled to leave the existing workspaces before the setup check is complete.

**Gate 2: both storage settings name your bucket.**
**Sealed Safety Data storage** is the destination for prompts, responses and model reasoning, which arrive encrypted in Anthropic's format and stay unreadable to your team although the bucket is yours. **Safety Case and Transcript storage** is the destination for the Safety Cases and Transcripts your team can open. *No-go* if either lacks your bucket.

**Gate 3: nobody skipped a setting labeled optional.**
The Claude Console may call **Safety Case and Transcript storage** optional, but EFS requires it. A blank setting might cause a failed save, or it might leave Anthropic Human Review on. Where the Console doesn't show the setting, the step is to reach your Anthropic account team before saving.

**Gate 4: the bucket selection has taken effect.**
Find the first new object under `slab/` or `safeguards-data/slab/` in the bucket and note its arrival time. *Go* 10 minutes later. An object that arrives at 14:05 clears the gate at 14:15. Until then, only test requests free of sensitive data are allowed, because Sealed Safety Data might still reach Anthropic-managed storage. Neither a brand-new workspace nor a Legacy ZDR arrangement exempts you. If another workspace already writes to this bucket, ask your account team before proceeding.